Skiers at a mountain resort chat with an assistant built on the Claude API. To keep the history tidy, its developer saves only Claude's text and final function call, and answers every ID found in the response. The second request gets rejected.

The assistant uses the tool search tool, which lets Claude look up tools marked `defer_loading: true` and load them on demand. A follow-up request has three parts:

1. Claude's assistant content, unchanged, with the `server_tool_use` and `tool_search_tool_result` blocks left in.
2. A user message holding the `tool_result` for the discovered tool, such as `get_lift_status`.
3. The same `tools` array: the search tool plus every deferred definition.

The search itself runs on Anthropic's servers, and its ID begins with `srvtoolu_`. Sending a `tool_result` for that ID makes the API reject the request, so only the discovered tool's `tool_use` block gets an answer.